# Worked example: reading a minimal `JoinSessionConfig` in Dart

A Flutter app that uses the Zoom Video SDK describes the session it wants to enter with a `JoinSessionConfig` object. The Zoom plugin for Claude (in anthropics/knowledge-work-plugins, under `partner-built/zoom-plugin`) gives this minimal shape in its "Session Join Pattern" example:

```dart
final joinConfig = JoinSessionConfig(
  sessionName: 'my-session',
  token: '<VIDEO_SDK_JWT>',
  userName: 'Mobile User',
  audioOptions: {'connect': true, 'mute': true},
  videoOptions: {'localVideoOn': true},
);
await zoom.joinSession(joinConfig);
```

Five fields are set, and they fall into two groups by the kind of value they hold.

Three of them take strings. `sessionName` is `'my-session'` and `userName` is `'Mobile User'`. The third, `token`, holds a placeholder that stands for the Video SDK JWT, or JSON Web Token.

The remaining two take Dart maps, which are sets of key and value pairs written in braces. `audioOptions` receives `{'connect': true, 'mute': true}`, a map with two keys. `videoOptions` receives `{'localVideoOn': true}`, a map with one key. Every value in both maps is the boolean `true`.

Building the object does not by itself join the session. The join is the last line, `await zoom.joinSession(joinConfig);`, which passes the finished `JoinSessionConfig` to `joinSession` and awaits the call. The snippet therefore consists of two statements: one that assembles the five fields into `joinConfig`, and one that uses it to join. It calls the method on an object named `zoom` without showing how that object is created.